`aws-external-anthropic:ListComplianceActivities` gives a principal on Claude Platform on AWS read access to the Activity Feed, a part of the Compliance API. The Activity Feed is an audit log that spans the whole organization, and access transparency events are among its contents. The action covers one route, `GET /v1/compliance/activities`. Holding the IAM action is not sufficient by itself, because that route returns an error until the organization has set up the Compliance API.